**Changing a clinic deadline while keeping its history**

When a court grants a continuance and a due date moves, when a deadline is reassigned to another student, or when someone needs to add notes, the existing entry has to change without losing a record of what happened. The legal-clinic plugin in the repository anthropics/claude-for-legal handles this by adding a dated inline note on every modification, so anyone reading the entry can see its history. The `/deadlines` skill mode that does this is `--update`, invoked with the entry's id as `/deadlines --update [id]`.